A company that builds a product or service on the Claude Agent SDK for Python and offers it to its own customers and end users is using the SDK under the same agreement that covers other use of it: Anthropic's Commercial Terms of Service. To the extent that a particular component or dependency falls under a different license, shown in that component's LICENSE file, it is excepted from those terms.